`between_tools` and `disabled` are the thinking settings that conflict with per-message `effort`, each on one model. Per-message `effort` is the beta (`mid-conversation-output-config-2026-07-01`) in which a system message sets effort through `output_config`. Claude Sonnet 5.5 supports it only with thinking on and returns a 400 when it is combined with `between_tools`. Claude Haiku 5.5 likewise supports it only with thinking on, and there the 400 comes from combining it with `disabled`.